Should a C# client reply when a custom tool call arrives already denied? No: in Claude Managed Agents (beta) the server answers such a call itself. A call that arrives already allowed is the opposite case and runs immediately. These outcomes correspond to `"deny"` and `"allow"` from `e.EvaluatedPermission?.Raw()` on a `BetaManagedAgentsAgentCustomToolUseEvent`, with `"ask"` as the third known value. Anything outside those three, null included, is a reason to halt with an exception such as `InvalidOperationException` instead of executing the tool.

```csharp
if (permission != "allow" && permission != "ask" && permission != "deny")
    throw new InvalidOperationException($"Not running {call.ID}: its permission is '{permission}'");
```